A game writer's tool still runs on Claude Haiku 4.5 and generates long quest dialogue that overflows a single request. His workaround is to split each prompt into pieces and stitch the answers together, which leaves visible seams.

The Claude Cookbook notebook "Sampling responses from Claude beyond the max tokens limit" (May 8, 2024) shows a continuation technique for the Claude API in Python. It gets a response longer than one request's `max_tokens` limit by using a prefill: the content of the previous, cut-off message is sent back as an assistant message at the end of the next request.

One condition matters. Assistant-message prefill is only accepted on the legacy Claude Haiku 4.5 (`claude-haiku-4-5`). Claude Opus 5.5, Claude Sonnet 5.5, Claude Fable 5.1 and Claude Haiku 5.5 return a 400 for such a request, so on those models he would continue with a new user turn instead.